**Long-session context management on Claude Opus 5.6**

*We run both compaction and context editing for all-day agent sessions. Anything different from Claude Opus 5.5?*

Each of these beta features changes. For compaction, which summarizes a conversation, Claude Opus 5.6 writes longer summaries than Claude Opus 5.5. With a low `max_tokens` (`maxTokens` in Java and PHP, `MaxTokens` in C# and Go), a summary can be cut off or missing, so leave room for it.

Context editing can clear old tool results from a conversation. Claude Opus 5.5 gets a warning before that happens, and Claude Opus 5.6 doesn't. Check that your agent saves the results it needs in time. Both differences can affect an application even when the API returns no error.